Claude may report in a channel that Amplitude denied a request even though the sign-in for Claude Tag's Amplitude connector went through. On the sign-in route, Amplitude controls what the connected account can read and change, so the check happens in Amplitude. Review two settings there, the role and the project access, on the dedicated Amplitude user that the admin signed in as.